Before any script can pull spend rankings or usage trends for a Claude Enterprise organization through the Analytics API, it needs a key. An analyst or admin building that script should ask the Primary Owner, who goes to Organization settings > API and creates one. The scope to give the key is `read:analytics`.